An internal dashboard that Aisha built shows "12" as the cost of an agent run, and her manager asks whether a short job really cost twelve dollars. It cost twelve cents.

Every cost amount that the Claude Managed Agents API returns, `usage.list_cost` included, uses the same encoding as a session budget's amount: an integer string in minor units. The field `list_cost` is the session's tracked token cost at public list prices. In Python, a small helper renders such amounts as dollars:

```python
from decimal import Decimal

def usd(money) -> str:
    return f"${Decimal(money.amount) / 100:.2f}"

print(usd(session.usage.list_cost))
print(usd(session.budget.max_list_cost))
```

Here `session` is a budgeted session object, for example one returned by `client.beta.sessions.retrieve`. The cost fields need `anthropic>=0.121.0` and the `managed-agents-2026-04-01` beta header.